A team running a trivia-question generator on Claude Opus 5 wants the model to write without reasoning first. One developer deletes the `thinking` parameter from the Claude API request and finds that the model still thinks. Another turns thinking off explicitly while `effort` is set to `max`, and receives a 400.

Both results follow from how Claude Opus 5 works. Thinking is on by default, so omitting the parameter runs adaptive thinking and does not disable it. Switching it off takes an explicit setting:

```
thinking: {type: "disabled"}
```

Claude Opus 5 accepts that setting only when `effort` is `high` or below. At `xhigh` or `max`, the same setting returns a 400. To get answers without thinking, the team sends the disabled setting and keeps `effort` at `high` or lower.